**I've always heard never to wrap the Anthropic SDK in my own retry loop. But my long jobs under async tools die whenever the Claude API is overloaded for a few minutes. Am I stuck?**

This case is an exception to that advice. With async tools on the Messages API, your application runs slow tool work between requests. In Anthropic's reference Python loop, a request that still fails after the SDK's 10 retries ends the loop and stops that work.

If the work has to outlast those retries, catch overload and connection errors and send the request again while calls are running. Put a delay between attempts and set a limit on them. The outer retry is justified here because it keeps the running work alive.